A small studio originally built its mood-board app for a different AI host, where users launch it directly. Now they are bringing the remote connector to Claude, and the lead engineer notices that the tool's `_meta` already has an `openai/ui` key. She wonders whether it carries over.

Claude reads that same key for MCP App entry points, the marks that let Claude list an app on the Artifacts page. The key comes from the OpenAI MCP extensions. What she must check is that `_meta` also contains `ui.resourceUri`, because Claude needs it:

```json
"_meta": {
  "ui": { "resourceUri": "ui://moodboard/home" },
  "openai/ui": { "entrypoints": [{ "type": "global" }] }
}
```

Listing also requires a Verified or custom connector, an organization with access to entry points, and users with the unified Claude experience.